Kostiantyn Vlasenko is a Kyiv-based project manager at Mythical Games with a decade of experience in the role. Until February 2026 he had never shipped a line of code. That month he decided to build a project for the Built With Opus 4.6 Claude Code Hackathon. He made his stress management app, Respiro, with Claude Code, working with no team and no programming experience, according to Anthropic's profile of May 1, 2026.